Six Opus versions (Claude Opus 5.6, 5.5, 5, 4.8, 4.7, 4.6), four Sonnet versions (Claude Sonnet 5.6, 5.5, 5, 4.6), four Mythos models (Claude Mythos 5.2, 5.1, 5, Claude Mythos Preview), three Fable versions (Claude Fable 5.2, 5.1, 5) and Claude Haiku 5.5 add up to 18 models. Each can decide per request whether and how much to reason, through either Managed Agents or the Messages API. This set is the Claude API's model list for adaptive thinking.